Claude had finished replying to Darnell, a game developer, but one of its background agents was still working through asset files on his remote build machine when the process there died. He assumed that the work was abandoned, since Claude wasn't in the middle of answering him.

In a Claude Desktop SSH remote session, the Claude Code engine runs on the host. While the app stays open, Claude Desktop 19.28495.1 or later can start a fresh engine and tell Claude to continue where no turn was open but a background agent was running when the engine ended. A turn is Claude's work until it finishes responding.

Claude Desktop doesn't check first for commands that the old engine left running, and it stops after three continues or 24 hours. It does this at most once between two of Darnell's messages.